Tomasz, an IT administrator at a publishing house, keeps a spreadsheet of how much each editor may spend on Claude and how close they are to the cap. It is always out of date, and one editor needs a personal exception.

The spend limits resource of the Claude Enterprise Admin API replaces the spreadsheet. The API is in public beta for Enterprise plans with usage credits enabled, and this resource has four endpoints:

```
GET    /v1/organizations/spend_limits/effective
GET    /v1/organizations/spend_limits/{spend_limit_id}
POST   /v1/organizations/spend_limits
DELETE /v1/organizations/spend_limits/{spend_limit_id}
```

Together they read each member's effective limit (the cap that actually applies) and period-to-date spend, and they set or clear a per-user override, a limit written for one member. Tomasz reads the `effective` endpoint for the full picture, uses `POST` to create the editor's exception, and uses `DELETE` to remove it later.